The on-page SEO checklist in the content-creation skill of Anthropic's marketing plugin (in the knowledge-work-plugins GitHub repository) sets requirements for three page elements, all of which should include the primary keyword, meaning the one main search term chosen for the piece. The title tag stays under 60 characters. The meta description stays under 160 characters and should compel the click. The URL slug is short and descriptive.